**The tool call that seems to hang**

A travel startup's backend waits for the whole agent session to go quiet before it runs the fare-search function that the agent requested. Some requests sit unanswered for a long time, and a few are never answered.

The wait itself is the bug. In Claude Managed Agents (beta), a session remains `running` as long as it has other work, so a `session.status_idle` event for one call may arrive much later or not at all. When the `agent.custom_tool_use` event includes `evaluated_permission`, the server's decision is already there, and the backend should respond the moment the event arrives:

- `allow`: run the tool, then send `user.custom_tool_result`.
- `ask`: send `user.tool_confirmation`.
- `deny`: leave the tool unrun.

This applies only when `evaluated_permission` is present. An event without the field does have to wait for an idle event that lists its id.